**How are EFS Safety Cases delivered on Amazon Bedrock?**

*I was about to write a poller for a Safety Case endpoint. Which one should a Bedrock platform call?*

For Enterprise Frontier Safeguards (EFS) platforms on Amazon Bedrock, Safety Cases come only as files, so your integration should read the bucket. A Safety Case is raised when automated review finds possible misuse. The Case file appears in the EFS storage bucket under `review-cases/` and lists the flagged transcripts.

Responses are files too. Whoever holds the bucket reads the transcripts, investigates, and saves a response as `review-responses/CASE_ID.json`, with the Case's ID as `CASE_ID`. The deadline is 7 calendar days from the Case's arrival.